**We use PayPal and Square. If a QuickBooks deposit has no PayPal match, does the month-end-prep skill flag it straight away?**

No. For businesses with several payment processors, the settlements reference in the month-end-prep skill of Anthropic's Small Business plugin says to run the reconciliation logic independently for each processor and then aggregate the flags, which are the labels put on items that failed to match. It gives this exact case as its example: a QuickBooks deposit that doesn't match PayPal may legitimately be a Square payout. The deposit should not be flagged until all connected processors have been checked, which in your setup means both PayPal and Square.